# Compliance Settings and the Compliance API

In the Claude API, an organization has a resource called Compliance Settings that controls whether the Compliance API is on. The resource is changed with the Update Compliance Settings endpoint, `POST /v1/organizations/compliance_settings`. Its `state` field reports whether the Compliance API is enabled.

## What each state does

The `state` value governs two things together: the Compliance API itself and the capture of organization activity events.

- **`enabled`** turns on the Compliance API and begins capturing organization activity events.
- **`disabled`** turns off the Compliance API and stops capturing those events.

## The Access Transparency exception

One class of event does not follow the switch. Access Transparency events continue to be captured during any period in which the Compliance API is disabled. When the organization enables the Compliance API again, the Compliance API activity feed returns them. A disabled period therefore stops the capture of other organization activity events but not of these.

## Automated provisioning

Automated provisioning never disables compliance settings. An organization whose `state` is `enabled` will not be moved to `disabled` by that process.

## Review questions

1. Which endpoint turns the Compliance API on or off? `POST /v1/organizations/compliance_settings`.
2. Which events are still captured while `state` is `disabled`? Access Transparency events.
3. What does `state` tell you? Whether the Compliance API is enabled for the organization.